Before asking IT to hook up more apps, office manager Hana wants a list of what kind of lookup each one would add to her company-wide search.

The source-management skill in Anthropic's Enterprise Search plugin names six categories of source. Each is written as a placeholder starting with `~~`, and the plugin's CONNECTORS.md is the place to check unfamiliar placeholders. The key capabilities are these. `~~chat` can search messages and read channels and threads. `~~email` can search messages and read individual emails. `~~cloud storage` can search files and fetch document contents. `~~project tracker` offers task search and typeahead search. `~~CRM` queries records such as accounts, contacts and opportunities. `~~knowledge base` supports semantic search and keyword search. If Hana mostly needs the text inside shared documents, `~~cloud storage` is the category to request.